**`states.get(call.id, call.evaluated_permission)` (Managed Agents, Python)**

This lookup yields a tool call's current state in the Python reference tool loop for Claude Managed Agents (beta; Python 3.11+, `anthropic` 2.19.0+). `states` holds the confirmations and results recorded so far, keyed by call ID. With nothing recorded, the `evaluated_permission` field of the tool-use event supplies the state. A custom tool call must then be `ask`, `allow`, `deny` or closed; any other value raises `RuntimeError`, and the tool stays unexecuted.

```python
state = states.get(call.id, call.evaluated_permission)
...
if state == "allow":
    return run
raise RuntimeError(f"Not running {call.id}: its permission is {state}")
```